# Troubleshooting: `403 Invalid Host` when Claude connects to a tunneled MCP server

**Symptom.** An MCP server on your machine is exposed through a tunnel and added to Claude as a custom connector (a connector added by URL). The connection fails, and the server answers with `403` and `Invalid Host: <hostname>`, where the hostname is the tunnel's.

**Background.** Claude's requests come from Anthropic's infrastructure, so a local server needs a public URL. A tunnel such as Cloudflare Tunnel or `ngrok` supplies one, and that tunnel URL is what you add as the connector.

**Cause.** Servers built with `createMcpExpressApp()` from the MCP TypeScript SDK have DNS rebinding protection. It accepts three values in the `Host` header: `localhost`, `127.0.0.1`, and `[::1]`. A request that carries the tunnel's hostname in that header is rejected.

**Fix.** For the time you test through the tunnel, list its hostname in `allowedHosts`. Put your own tunnel hostname in place of `abc123.example.com`:

```js
const app = createMcpExpressApp({ allowedHosts: ['localhost', '127.0.0.1', 'abc123.example.com'] });
```

**Confirming the result.** Look for the connector at https://claude.ai/customize/connectors/yours. If the entry shows **Connect** or **Reconnect**, sign-in hasn't finished, and that still needs to be resolved before the connection counts as working.

**Warning.** While the tunnel is up, your local server is exposed to the public internet. Leave the server's authentication enabled for as long as you tunnel, including while you debug this error, and shut the tunnel down once testing is over.